A beekeeping forum uses Claude to summarize long threads, and its Ruby code picks a message for moderators by searching the error text. The Claude API Ruby SDK has classes for common HTTP statuses, in the `Anthropic::Errors` module, with names ending in `Error`: `BadRequestError` (400), `AuthenticationError` (401), `PermissionDeniedError` (403), `NotFoundError` (404), `ConflictError` (409), `ContentTooLargeError` (413), `UnprocessableEntityError` (422), `RateLimitError` (429), `GatewayTimeoutError` (504), and `OverloadedError` (529).

```ruby
rescue Anthropic::Errors::AuthenticationError
  # 401: credential problem
rescue Anthropic::Errors::ContentTooLargeError
  # 413: request too large
```

Each class also catches its subclasses, so narrower ones come first. These classes match by status, so an error event inside a stream matches none of them; rescue `APIStatusError` for that.